**How estate-and-tax-brief starts its data pull**

After the household is confirmed, the estate-and-tax-brief skill in Anthropic's Claude for Financial Advisors plugin tells Claude to pull from all connected systems in parallel, so that one slow or missing system degrades only its own section of the brief. Claude is to tell the advisor beforehand what it is gathering and why, so a slow pull doesn't look like a silent hang. The skill also says not to ask "should I start?". Its approval gates are the CRM writes in Step 8 and any format conversion at the end.